# Porting checklist: the betas a Claude file-reading tool depends on

Use this list when an agent that adds a file-reading tool mid-conversation moves between Claude platforms.

**1. Know why the betas are needed.** Claude's replayed `thinking` blocks are checked against the conversation that preceded them, and changing `tools` counts as an edit. The append-only route declares the new tool with `defer_loading: true` and announces it with a `tool_addition` block, which requires the beta `mid-conversation-tool-changes-2026-07-01`. The route works only if `tools` already holds a non-deferred tool. A second beta, `thinking-binding-controls-2026-08-01`, makes the response include `input_transformations`, where dropped thinking is reported.

**2. Confirm that the target accepts each beta.** Names are spelled the same wherever they are accepted, but acceptance varies by platform.

**3. Put the names where the platform reads them.**

| Platform | Location |
|---|---|
| Claude API, Claude Platform on AWS, Microsoft Foundry, Google Cloud, Claude in Amazon Bedrock (`bedrock-mantle` endpoints) | `anthropic-beta` header |
| Amazon Bedrock InvokeModel API | `anthropic_beta` array in the request body, one name per element |

**4. Join multiple names into one header.** Google Cloud uses one `anthropic-beta` header and disregards any others.

```
anthropic-beta: thinking-binding-controls-2026-08-01,mid-conversation-tool-changes-2026-07-01
```

**5. Do not read silence as success.** When `thinking-binding-controls-2026-08-01` fails to arrive, `input_transformations` is absent and blocks are dropped without notice. That says nothing about whether the history was edited.